**Q: A colleague told me that under Enterprise Frontier Safeguards, Anthropic won't train Claude on our data but may still use it to improve its misuse classifiers. True?**

No. Anthropic states that inputs and outputs under Enterprise Frontier Safeguards (EFS) are used only for automated safety monitoring, the layer that looks for misuse across many requests, and never for model or classifier training. That is one of three guarantees Anthropic lists for EFS. Another is zero data retention: neither Anthropic nor the cloud provider retains the customers' data. The remaining one is no human review by Anthropic or the cloud provider, meaning that only automated safety monitoring and the storage owner (your company or your customer) access stored inputs and outputs.